An append-only harness never alters what it has already sent to Claude Fable 5.2 and only adds new content after it. This design has two benefits: the cache hit rate stays high, and no thinking is dropped. Two exceptions exist for making the history shorter without triggering the error for invalid thinking blocks. The first is context editing. The second is compaction, provided that no earlier turns are kept after the summary.